**Questions and answers: severity norms and mood tiers in oncall-kit**

The fictional policy `examples/run1-webshop/ONCALL.md` in Anthropic's anthropics/oncall-kit repository contains two graded scales for a made-up web shop's checkout on-call. All values are examples.

*What do the severity norms decide?*
They decide how a finding reaches people. A page goes out at any hour when checkout is down or degraded for real users now. A business-hours ping covers a single-processor oddity with healthy failover, or trends that are elevated but under threshold. Everything else is a morning log line.

*What do the mood tiers decide?*
They belong to the weather report, an opt-in routine that updates a status canvas. The example's boundaries, set 2026-07-06, are these:

| Tier | checkout error rate | decline rate vs 7-day same-hour baseline |
|---|---|---|
| sunny | < 0.5% | < 1.3× |
| partly_cloudy | 0.5–1% | 1.3–1.8× |
| overcast | 1–2% | 1.8–2.5× |
| stormy | > 2% | > 2.5× |

*Do the two scales use the same numbers?*
Only in part. The paging threshold for error rate is > 2%, the same as stormy, but it must also be sustained for more than 5 min. Declines page at > 2× baseline, while stormy begins above 2.5×.

*Can the weather skill pick its own boundaries?*
No. It reads them from the policy file and never invents them.

*Does the report speed up during trouble?*
Yes. The cadence targets are 60 min when quiet, 20 min with any incident open, and 10 min with a page-severity incident open.

*Does either scale let the agent fix things?*
No. Pages, channel messages and canvas updates are among its permitted outputs, but it never changes a monitored system, and humans perform all mitigation.